**Q: What happens to a blocked connector's details in the Claude API once it's dropped from the claude.ai connector directory?**

In a Connector Request Block from the beta Connectors API (Claude Enterprise only), the fields of `directory_connector` react differently to delisting. `description`, the listing's one-line description, becomes null, and so does `directory_url`, the listing's page in the connector directory on claude.ai. Both can also be null for a connector that's still listed: `description` when the listing gives none, and `directory_url` when the listing has no page yet.

`name`, the display name members see, behaves differently. After delisting it holds the name the directory last gave the connector, or null.